Solo developer Nikhil keeps his app's generated reports in a bucket at a cloud storage provider, so the host name sits on the provider's domain and not on his own. He wonders whether his connector can hand those reports back to Claude from there.

Returning a report is a download in file transfers for Claude connectors, and Anthropic must approve the host that stores it. For a bucket or account host on a storage provider's domain, Nikhil enters the exact host name under **File hosts** in the developer portal at claude.ai/directory/manage. A reviewer can ask him to confirm that it's his.

If the portal refuses the host, he serves the files from a host on his own domain. Claude refuses URLs on another company's storage or CDN host that all its customers share.